An expense-splitting app in Java lets Claude add up two amounts. The developer's first instinct is to dig values out of raw JSON and hand back a `double`.

The beta tool runner in the Claude Java SDK asks for something different on both ends. A tool is a `BetaRunnableTool`, made of an input class and a function. That function is handed an already parsed instance of the input class, so arguments are ordinary fields. Its return type is `BetaToolResultBlockParam.Content`; text is wrapped using `BetaToolResultBlockParam.Content.ofString()`, and a number should be turned into a string beforehand.

```java
@JsonClassDescription("Add two numbers together")
static class CalculateSum {
    @JsonPropertyDescription("First number")
    public double a;

    @JsonPropertyDescription("Second number")
    public double b;
}

BetaRunnableTool calculateSum = BetaRunnableTool.of(
    CalculateSum.class,
    input -> BetaToolResultBlockParam.Content.ofString(
        String.valueOf(input.a + input.b)));
```

`BetaToolResultBlockParam` is imported from `com.anthropic.models.beta.messages`.